Rafael maintains a build system and wrote his own cleanup script for the extra git checkouts that Claude Code's background tasks use. One morning he tries to delete a finished task, the delete is refused, and the screen says only `worktree could not be removed (WorktreeRemove hook failed)`. He has to search the debug log to see what his script printed.

He is on an older build. Agent view, the research-preview screen that `claude agents` opens for background sessions, got a more detailed refusal in Claude Code v2.1.268. From that release, when git or a `WorktreeRemove` hook couldn't remove the session's worktree, the message named the cause, including how the hook ended and the start of its stderr. Earlier versions showed only that short line or git's error and sent the hook's stderr to the debug log alone. On v2.1.268 or later, Rafael can read the cause in the refusal itself.